**Q: In Anthropic's agent timeline template for financial firms, the SR 11-7 model risk assessment comes first, during infrastructure setup. Have I got that right?**

No, it comes later. The timeline template in Anthropic's financial services guide to building autonomous AI agents places the model risk assessment under SR 11-7, a model risk guideline, in its third phase, Production Readiness. That phase also covers an information security review, business continuity planning and a controlled production release. The first phase, Technical Foundation, has different milestones: Bedrock setup in a production VPC with security controls per FFIEC guidelines, Claude model access and testing, and MCP server deployment for 1-2 data sources.